**Q: How do I put code in an html-plan page? Some of it is already in the repo and some I'm only proposing.**

Both go in html-plan's `doc-code` block. For existing code, set `src` and `lines="a-b"`; `lines="40"` is a single line. Pack, the tool that builds the final page, reads the file under `--root` and stamps the commit if that folder is a git checkout. `ref="<sha|branch>"` reads the file from git.

For code that does not exist, the html-plan skill says to paste a sketch and put "sketch" in `title`. `lang` sets the highlighting, and `start="38"` sets the first line number.

```html
<doc-code title="limits.ts · sketch" lang="ts">
<script type="text/plain">
export async function assertUnderLimit(userId: string) {
  if (await store.countScheduled(userId) >= 50) throw new LimitError(50)
}
</script>
</doc-code>
```